An amateur-astronomy planner has an agent that queries a weather tool and an MCP server of star catalogs before recommending what to observe tonight. Its developer turned on live text and expected the catalog lookups to trickle in character by character too. Only the agent's prose does.

That is how event deltas behave in Claude Managed Agents (beta, header `managed-agents-2026-04-01`). These live previews, requested with the `event_deltas[]` query parameter, cover assistant text, and only on the single thread that the connection is reading. Tool use, tool results and MCP results are never previewed, so the lookup panel cannot be driven by `event_delta` events.

The one-thread limit matters if the planner later adds subagents. The session-level stream previews the primary thread, and a subagent's text appears live only on its own stream, `GET /v1/sessions/{session_id}/threads/{thread_id}/stream`, opened with the same parameter.